Tools, prompts, and resources are the three items that sit together on one side of the basic Model Context Protocol (MCP) architecture. They are not kept in the MCP Client, which is the developer's own server doing the connecting. The component that contains all three, and that acts as an interface to an outside service like GitHub, AWS, or a database, is the MCP Server.